**What goes in the Domain and Ports fields of a block?**

*I'm filling in the form to block a domain in Claude Tag. If I skip the ports box, does it just block 443? And will `*.example.com` catch everything for that site?*

Neither assumption holds. Leaving **Ports (optional)** empty blocks every port on the host, so fill it in only when you want to block particular ports.

**Domain** takes the hostname to block. A wildcard such as `*.example.com` reaches the subdomains, but `example.com` itself falls outside it. If you want the bare domain stopped along with its subdomains, the wildcard alone won't do it, and `example.com` needs a block of its own.